**Q: Claude Code behind a gateway: what can't managed settings keys replicate from the HIPAA configuration?**

Sessions that go through an LLM gateway aren't eligible for the HIPAA configuration, and the managed settings keys that restrict features for them leave gaps. Two examples:

- **Cloud sessions:** no managed key turns them off.
- **Anthropic credentials in child processes:** the HIPAA configuration removes these credentials from the processes that Claude Code starts, and no settings key does only that.

These are examples, so don't read them as the complete list of gaps. Whatever combination of keys you deploy in the managed settings file, a Claude Code gateway session remains ineligible for the HIPAA configuration.